`missing_fiat` and `negative_balance` are two values of the `type` field on TRES Finance financial issues, the problems flagged during cost basis calculation. As the tres-cost-basis skill in the TRES Finance plugin for Claude Code describes them, `missing_fiat` means a sub-transaction has no fiat price; it affects cost basis accuracy and can be resolved with a bulk fiat edit. `negative_balance` means inventory went below zero, with more sold than acquired, and it usually points to missing inflow transactions.